**Two tickets about the same warning**

A university help desk receives two tickets from researchers who saw a warning in their local Code sessions in Claude Desktop. Omar, the technician on duty, has to decide what to do with each.

Both saw the **Claude Code notice**, which Claude Desktop 18.19841.1 and later shows when the shell command sandbox is on but doesn't start on a macOS or Linux device. The ending of the notice decides the next step.

The first notice ends with `Cause:`, so Omar fixes that cause on the device. If Linux packages are missing, he installs `bubblewrap` alone, checks that it starts for the users who run sessions, and adds `socat` only if every check passes.

The second notice has no `Cause:`. Omar asks that researcher to start a new session and, if the notice returns, to send him the error from the failed command above it.